To have a GitLab-hosted plugin marketplace update on claude.ai whenever someone pushes to the default branch, the GitLab project needs a webhook. If the access token in your organization's GitLab configuration (public beta) couldn't create it, you add it yourself with the URL and token that Claude provides. Before saving that webhook in GitLab, make sure **Push events** is turned on.